**A teammate told me the model that checks `/goal` conditions is a free extra that runs separately from our provider setup. True?**

Neither part is right. With `/goal` in Claude Code, a small fast model serves as the evaluator: after a turn, it receives the completion condition and the conversation so far, then decides whether the condition is met, not yet met, or impossible. It runs on whichever provider your session is configured for, so it follows your existing setup. It also costs money, because evaluation tokens are billed in addition to what the main turns spend. When you estimate the cost of a goal, count the evaluations along with Claude's working turns.